**Agent names and frontmatter booleans in Claude Code 2.1.218**

Agent markdown files in Claude Code reject, as of version 2.1.218, any agent name that contains `:`, because that character is reserved for plugin namespacing. The release also widened what counts as a boolean in skill and plugin frontmatter. Alongside `true` and `false`, the values `yes`, `no`, `on`, `off`, `1` and `0` are accepted, and they are case-insensitive.